A server may log a plugin download that no installation follows. From Claude Desktop 20.10192.0, a user viewing the page of a plugin they haven't added, stored in an archive or another repository, triggers a marketplace refetch and a temporary download that shows the contents and is then deleted. Routine polling, for the latest commit or `marketplace.json`, is capped at once every 10 seconds per device and marketplace. A change prompts a fresh clone or downloads of the archives for plugins in use, or of all listed archives before 19.39161.0. This is the load of an unpinned plugin marketplace in Claude Desktop on 3P.